A biomedical engineer is writing the study plan for a wearable pump and needs wording for serious, unforeseen trouble caused by the hardware.

Section 8.4.1 of the clinical protocol template in the clinical-trial-protocol skill, from Anthropic's anthropics/healthcare repository, adds example text for device protocols. It says the definition of an unanticipated problem could include an unanticipated adverse device effect, citing 21 CFR 812.3(s). That means any serious adverse effect on health or safety, or any life-threatening problem or death, caused by or associated with a device, if it was not previously identified in nature, severity or degree of incidence in the investigational plan or application (including a supplementary plan or application). It also covers any other unanticipated serious problem associated with a device that relates to the rights, safety or welfare of subjects. The engineer can incorporate this text as written or tailor it to the protocol.